**Q: What stops someone from just uploading a blocked document into a Claude chat, or pasting its text?**

Sensitivity label blocking doesn't stop either action. The feature, in beta for Claude Enterprise plans, doesn't check files given to Claude directly, outside the Microsoft 365 connector. That includes files attached in chat, projects, or Cowork, and local files in Cowork.

Pasted, typed, or quoted text isn't checked either. Text copied from a document with a blocked Microsoft Purview label gets through, and so does an unlabeled reply, forward, or draft that quotes a blocked email. Because not all files or surfaces are covered, label blocking shouldn't replace your organization's own access controls.